**The instructions field of a memory_store resource**

`instructions` is a field on the `memory_store` resource that you pass in a session's `resources` array in Claude Managed Agents (beta). It is per-attachment guidance: it tells Claude how to use this particular store in this particular session. The Python dictionary below asks Claude to consult and maintain a shopper's preferences:

```python
memory_resource = {
    "type": "memory_store",
    "memory_store_id": store.id,
    "access": "read_write",
    "instructions": (
        "This customer's personal preferences: sizes, style, budget, and "
        "materials to avoid. Check it at the start of every conversation "
        "and update it whenever you learn something new."
    ),
}
```